**Q: How does the MCP Registry know that the npm package I point to really belongs to the server I'm listing? Do I have to put anything in the package?**

Yes, one property. The MCP Registry (currently in preview) verifies that a Model Context Protocol server's underlying package matches its metadata. For npm packages, you make that check possible by adding `mcpName` to `package.json`:

```diff
 {
   "name": "@my-username/mcp-weather-server",
   "version": "1.0.1",
+  "mcpName": "io.github.my-username/weather",
   "main": "index.js",
```

Add it before you publish the package to npm. The `mcpName` approach is the npm mechanism; PyPI, NuGet, OCI and MCPB packages each go through a different ownership-verification step.